**Linking hook events to OpenTelemetry data in the TypeScript Claude Agent SDK**

Someone who records both hook activity and OpenTelemetry prompt-level events needs a value that ties the two together. In release 0.3.196, the Claude Agent SDK for TypeScript put such a value into hook input payloads. A hook reads it from its input under the field name `prompt_id`, which requires version 0.3.196 or later.